**Q: I always fix host key errors by connecting once from a terminal. That did nothing for "SSH host key verification failed" in Claude Desktop. We run `StrictHostKeyChecking yes`, if it matters.**

It does matter. When Claude Desktop connects through the device's OpenSSH client and `StrictHostKeyChecking yes` applies to the host, connecting from a terminal doesn't record the host's key. The key remains unknown, and the SSH remote session fails the check again.

Use one of these fixes instead:

- Check the host's key, then add it to the system-wide `known_hosts` file.
- Give the host a certificate from your organization's host certificate authority.

After either change, retry the SSH remote session in Claude Desktop.